External MCP can be used on a HIPAA-ready API organization on Claude Platform, but Anthropic's Business Associate Agreement (BAA) does not cover sending data to third parties through it. Administrators who enable External MCP take on the responsibility of ensuring that their workforce uses it in compliance with applicable legal obligations.